**Q: What goes on a purchase order drafted by the inventory-planner skill?**

The inventory-planner skill in Anthropic's Small Business plugin drafts one purchase order (PO) per vendor, and its standard contents are these:

- The PO number
- The date, plus a requested delivery date based on lead time
- Ship-to and bill-to
- Line items, each with SKU, description, quantity, pack or unit of measure, unit price and extended price
- Subtotal, expected freight and total
- The owner's terms, payment method and contact

A line from the skill's worked example, PO 2041 to Ferguson Supply, reads "24 ea, 45/5 capacitor, USD 11.40 ea, USD 273.60". Here USD 11.40 is the unit price and USD 273.60 is the extended price for all 24.